**Code review: the transcription function in the Claude Cookbook's Deepgram notebook**

Under review is the core of the Python function from the Claude Cookbook notebook of April 10, 2024, which prepares a transcript for Claude by sending prerecorded audio to Deepgram.

```python
import requests
from deepgram import DeepgramClient, FileSource, PrerecordedOptions

DG_KEY = "your Deepgram API key"
AUDIO_FILE_URL = "https://static.deepgram.com/examples/nasa-spacewalk-interview.wav"

def main():
    try:
        deepgram = DeepgramClient(DG_KEY)
        response = requests.get(AUDIO_FILE_URL, timeout=60)
        if response.status_code == 200:
            buffer_data = response.content
        else:
            print("Failed to download audio file")
            return
        payload: FileSource = {"buffer": buffer_data}
        options = PrerecordedOptions(model="nova-2", smart_format=True)
        response = deepgram.listen.prerecorded.v("1").transcribe_file(payload, options)
    except Exception as e:
        print(f"Exception: {e}")
```

**Imports and client.** Three names come from the `deepgram` package, and each has one job here. `DeepgramClient` takes the API key and yields the client, `FileSource` annotates the payload, and `PrerecordedOptions` carries the settings.

**Input.** The default URL is Deepgram's own sample file. Swapping it for any other audio reachable by URL requires no further change to the function.

**Download.** Deepgram is not handed the URL. The function retrieves the file with `requests.get` and a timeout of 60, then sends the raw bytes under the `"buffer"` key. The status check stops the run early, with a printed message, whenever the server answers with anything other than 200.

**Transcription.** The options name the Deepgram model `nova-2` and turn on `smart_format`. The call goes through `listen.prerecorded.v("1")` to `transcribe_file`, which receives the payload first and the options second.

**Naming.** The variable `response` holds the HTTP download first and Deepgram's result afterward. Readers tracing the function should keep the two apart.